**Walkthrough: INC-2021, a fictional incident thread in the On-Call Kit**

The GitHub repository anthropics/oncall-kit keeps invented incident threads as test fixtures in the folder `test-fixtures/corpus/threads/`. One of them, INC-2021.md, opens with the heading "INC-2021 — 2026-05-08 (FICTIONAL — test fixture)". It describes no real outage. The file imitates a conversation in an incident channel, the chat room where a team works a problem after an alert, and it follows the incident from start to finish.

1. **Alert.** At 02:10 on 2026-05-08, an account called alerts-bot reports that `runner-capacity` is firing and points to #ci-alerts.
2. **Acknowledgement.** A responder named Priya Shah replies "on it."
3. **First guess.** Shah suspects cloud quota, rules it out because the quota dashboard is green, and turns to the autoscaler itself.
4. **Checks.** Her next message lists `runner.available` by pool, the autoscaler logs and one command that she marks as read-only:

```
kubectl get nodes | grep NotReady
```

She also compares node image and driver versions against the last known good ones.

5. **Root cause.** The thread records it as "autoscaler stuck; agents not joining after cloud API errors."
6. **Fix.** Shah restarts the autoscaler.
7. **Resolution.** A final message stamped +39m says that metrics are back to baseline and that she is resolving the incident.

Apart from the bot's alert, every message in the made-up thread comes from Shah. The file carries a 2026 Anthropic PBC copyright notice and the Apache-2.0 license identifier.